**Zoom has a Meeting SDK and a Video SDK, and I honestly can't tell them apart. What's the difference?**

They join different things. As compared in the meeting-bots guide of the partner-built Zoom plugin for Claude, the Meeting SDK joins Zoom meetings and offers full meeting features, while the Video SDK joins Video SDK sessions and offers core video features. The use cases differ as well. The guide associates the Meeting SDK with meeting bots and recording, and the Video SDK with custom video apps and telehealth. A bot that records a Zoom meeting therefore falls on the Meeting SDK side of that comparison.